**Q: I'm new to the Compliance API. A project ID in my queue returns 404. How can I work out what happened if I can't read the project anymore?**

Go to the Activity Feed, the Compliance API's record of activities. Compare your project ID with recent `claude_project_created` and `claude_project_deleted` activities. This works even for a removed project, because the feed keeps exposing a project's lifecycle events after the project itself is gone.

Keep two limits in mind while reconciling. A project deleted by your organization's retention policy gets no `claude_project_deleted` activity. Also, the API doesn't return every project in the new projects experience, so the 404 `not_found_error` can appear for a project that still exists.